At a game studio on a Team plan, Marcus leads the tools group and wants to check how much his colleagues rely on Claude Code. He has an ordinary member account. A friend who is an Admin at a bank on an Enterprise plan sees these numbers regularly, so Marcus wonders why he doesn't qualify.

Access to Claude Code usage analytics depends on both plan and role. On Team plans, only Owners and Primary Owners get it. Enterprise plans extend it to Owners, Primary Owners and Admins, with a seat condition: a usage-based Enterprise plan requires a Chat + Claude Code seat, and a seat-based Enterprise plan requires a Premium seat. That explains the friend's access. For Marcus, the practical route is to ask one of the studio's Owners or its Primary Owner to look up the figures.